Marisol, a consultant who rolls out Microsoft 365 tools for client companies, is reviewing a colleague's allow and deny rules for the Claude Office add-in. She wants to know which mistakes the tooling will flag for her.

The build script in the `claude-for-msft-365-install` plugin warns on each `access_policies` statement that has any of these problems:

- a bad `effect` (only `"allow"` and `"deny"` are valid)
- an unknown resource type or identifier type
- a missing or duplicate operator, since each identifier takes exactly one
- a `file_path` identifier on an `uploaded_file` resource, since uploads have no path

It also warns when a statement has a label-name rule (`mip_label_name`) with no GUID rule (`mip_label_guid`) beside it. The reason is that a label stored only in `docMetadata/LabelInfo.xml` carries its GUID but not its name, so a name rule can't match it.